**Q: I deployed the Managed Agents MCP server (TypeScript) over HTTP and long waits still get cut. I believe the server already sends keep-alives, so the proxy in front is the suspect. Sound right?**

That's right. While the agent works, nothing is written to the response, and Bun closes a connection that has been silent for `idleTimeout` seconds, 10 by default. Proxies and load balancers do the same. To let a quiet wait survive, `src/server-http.ts` in the anthropics/claude-quickstarts server sets the transport's SSE (server-sent events) keep-alive comment to every 5 seconds and Bun's `idleTimeout` to 30. If a proxy in front of your deploy still cuts long calls, its own idle timeout is shorter than 5 seconds or it buffers SSE.